**Q: I'm new to comps. Which terms does the comps-analysis skill want defined in the sheet's notes?**

Among the notes that Anthropic's comps-analysis skill (market-researcher plugin, financial-services repository) has Claude write for a comparable company analysis is a set of key definitions. One is the calculation method for EBITDA, or earnings before interest, tax, depreciation and amortization; the skill lists Gross Profit + D&A, or Operating Income + D&A, where D&A is depreciation and amortization. Another is the Free Cash Flow (FCF) formula, Operating CF - CapEx, meaning operating cash flow minus capital expenditure. The notes also explain special metrics such as Rule of 40 and FCF Conversion, and define time periods such as LTM (last twelve months) and the periods used to calculate CAGR (compound annual growth rate).